A hospital board member preparing for a strategy meeting wants an example of a health system that committed to a measurable, dated target for reducing clinicians' paperwork instead of a vague promise.

Banner Health set one. Facing a national provider shortage, it aimed for a 50% reduction of administrative tasks for clinicians by the end of 2029, while also improving patient and provider experience. The reasoning, as Anthropic's case study of Banner describes it, was to increase care access and capacity while letting medical professionals concentrate on caring for patients rather than on data entry. The 50% figure is a goal, not a reported result. The case study credits BannerWise, Banner's AI platform powered by Claude Sonnet 4.5, with creating a foundation for cutting provider administrative burden in half over four years.